**Q: What should I ask when pasting an unreadable error log into Claude?**

Ask for "probable root causes ranked by likelihood." That wording comes from Anthropic's October 2025 article "Fix software bugs faster with Claude," which names Claude Sonnet 4.5 as the model providing analysis in Claude.ai. According to Anthropic, Claude identifies patterns in the error data and highlights the specific service, configuration change or code path that is responsible. The intended result is a narrower action item. In the article's example, a team gets "check rate limiting in auth service" instead of "investigate API failures."